# Troubleshooting Programmatic Tool Calling in a Python agent

Programmatic Tool Calling (PTC) is the Claude API beta in which Claude writes code that calls your tools inside the code execution environment. The checks below use the Anthropic Python SDK and the identifiers from the Claude Cookbook tutorial dated November 24, 2025.

**A tool is never called from code execution.**
Look at its definition first. Any tool with no `allowed_callers` field falls back to model-only invocation, which means code execution cannot reach it. Adding `"code_execution_20250825"` to that field opts it in, provided the tool is safe for programmatic, repeated execution.

**The tool definitions look right, but PTC is still not in effect.**
Check how the request is sent. PTC needs the beta messages API, so the call must be `client.beta.messages.create`, and the `betas` list must contain `"advanced-tool-use-2025-11-20"`.

**It is unclear whether the container ID has to be sent back.**
That depends on the workflow. A stateful workflow, such as an agent loop that makes several requests, passes the ID of the code execution container with later requests. A single-turn workflow can skip it. For the stateful case, capture the ID after each response:

```python
if hasattr(response, "container") and response.container:
    container_id = response.container.id
    if hasattr(response.container, "expires_at"):
        print(f"[Container] Expires at: {response.container.expires_at}")
```

Then send it on the next request with `extra_body={"container": container_id}`.

**The container has expired.**
Containers have an expiration time, which `response.container.expires_at` reports. Once that time has passed, the workflow has to be restarted. Printing the value after each response, as above, shows how long the container has left. The tutorial's own expense analysis completed before its container expired.